Token expiry is something a Zoom Video SDK iOS app should handle explicitly, by way of refresh or rejoin, according to the Zoom plugin in the `anthropics/knowledge-work-plugins` repository. The token in question is the one the app fetches with `tokenClient.fetchVideoToken` and hands to `videoSDK.joinSession` to enter a session. This advice appears among the notes beneath the Swift code of the plugin's iOS Session Join Pattern, in the file `skills/video-sdk/ios/examples/session-join-pattern.md`.